Recovery checks, which Inference hooks (Claude Enterprise) run after the circuit breaker trips, send your AI security server only a prompt, and **Test connection** likewise sends only a test prompt. A server built purely for the beta file checks must therefore still return a verdict for prompts. If it doesn't answer the recovery prompt, the breaker stays tripped until you turn **Enforce verdicts** back on.